**Stdin input for `claude -p --cloud <session-id>`**

The Claude Code command that sends a follow-up to a running cloud session accepts its message on standard input as an alternative to a command-line argument. Leave out the quoted message after `-p` and pipe the text in:

```bash
echo "your message" | claude -p --cloud <session-id>
```

The piped text is queued into the session as one message, and the CLI exits without waiting for Claude's reply. Being logged in with `claude auth login` is required.